**Does every Claude Fable 5 agent need a `send_to_user` tool?**

*A colleague says it's mandatory for anything long-running. Ours only reports things like "checking the next file".*

It depends on your user experience. `send_to_user` is a client-side tool you define so the agent can display a message exactly as written without ending its turn. Add it whenever your product relies on getting content or direct user interactions across verbatim before the task finishes, for instance a code snippet the user needs now or an answer to a question asked mid-loop. An agent like yours, which only narrates routine progress, can generally go without it, because Claude Fable 5's own summaries are typically adequate for that purpose.